A systems administrator at a small hosting company has been handed a security tool to run on the company's servers, and she wants Claude to help with the practical work of setting it up, keeping it running and fixing it when it misbehaves. The tool is CrowdSec, and the Claude marketplace lists a plugin for it.

The CrowdSec plugin is an operational skill for installing, configuring, operating and debugging CrowdSec. Its marketplace listing describes it as a skill "that turns Claude into a hands-on CrowdSec operator." That description matches her need, because her tasks are operational ones: getting CrowdSec installed, adjusting its configuration, running it day to day and diagnosing faults.

The plugin's listing is at https://claude.com/marketplace/plugins/crowdsec. She uses the skill by describing what she needs in natural language, for example "Check CrowdSec health and show me current metrics".